Two months ago, Dale, a restaurant manager, added a Claude plugin on a friend's recommendation. He has since forgotten what came with it, and he has been guessing at prompts in the hope that something useful triggers.

The contents are listed for him. He goes to his plugins list at claude.ai/customize/plugins/yours and opens the plugin. Its page shows what the plugin contains, grouped by kind:

- skills, the instructions Claude follows when a task matches
- commands, which are named actions
- connectors, which give access to an external tool or data source
- agents, the specialists Claude can delegate part of a task to

With the names in front of him, Dale can use the skills and commands from the message box.